For data handling, the Claude API's bash tool has two eligibility statuses. It is eligible for zero data retention (ZDR), although restrictions apply to Covered Models, and it is eligible for HIPAA readiness. The applicable endpoint is `/v1/messages` with the `bash` tool. As a client-side tool, it runs in the developer's own environment: Claude requests commands, and the application executes them in a bash session that it owns.